**A file's content or a file's metadata in TypeScript**

Reading a file's metadata and reading its content are two different requests. The metadata, typed `FileMetadata`, comes from the file's own URL, and Anthropic's TypeScript SDK exposes that request as `client.files.retrieveMetadata`. The content comes from the `/content` sub-path of that URL, is handed back as a `Response`, and is obtained with `client.files.download`.

```ts
// GET /v1/files/{file_id}
client.files.retrieveMetadata(fileID, { ...params })
// GET /v1/files/{file_id}/content
client.files.download(fileID, { ...params })
```